**During discovery, doesn't the `grow` reviewer keep a prompt-injected agent from collecting extra access?**

It should not be counted on for that. In the openshell-policy threat model from anthropics/claude-quickstarts, an agent following injected instructions in the Discover phase, with proposals on, is held by the ceiling and nothing tighter. The ceiling is the most access that kind of agent may ever have, and the agent can ask for each ceiling rule and be given it. `grow`, which decides proposals, does not hold it as a control. Neither does the "used it" test in `promote`, because the agent decides what it uses. One check remains: a person reads the policy diff before any of it reaches other sessions.